Three weeks into arguing about how a new scheduling screen should behave, Priya's team still has nothing anyone can try. She wants to know how a team further along handles this. Anthropic's December 17, 2026 article "The path to an AI-native SDLC" lists this kind of long debate as a Design stage problem, and describes the most advanced level, Run, using Anthropic's own practice.

Anthropic said that for Claude Code it now planned more in PRs and prototypes and less in design docs. Many internal users tried the prototypes, and the team acted on their feedback. The Run level also changes project security review: if Claude rates a launch low risk, the team can approve its own review. That self-approval depends on the low-risk rating. For Priya, the example points toward a prototype that colleagues can use and react to.